**Changing or removing a task by ID**

Removing a task in the TypeScript Agent SDK means setting its `status` to `"deleted"` through the `TaskUpdate` tool:

```json
{ "taskId": "<task-id>", "status": "deleted" }
```

The same tool moves a task among `"pending"`, `"in_progress"` and `"completed"`. It can also patch `subject`, `description`, `activeForm`, `owner` and `metadata`, and it accepts the string arrays `addBlocks` and `addBlockedBy`. Only `taskId` is mandatory. Since SDK v0.3.268, models outside Claude Opus 4.7, Claude Sonnet 4.6, Claude Haiku 4.5 and earlier ones get this tool only by opting in.